ToolUniverse is a plugin in the Claude marketplace, where it appears as the ToolUniverse connector. Its listing calls it "an ecosystem for democratizing AI scientists" and says it comes with 600+ scientific tools. The listing also describes it as an ecosystem for creating AI scientist systems, and states that such systems can be made from any large language model (LLM).